**Q: I keep telemetry switched off in Claude Code, so I can't publish my design system with `/design-sync`, right?**

That no longer holds. Claude Code 2.1.334 changed `/design-sync` so that it publishes your design system to Claude with telemetry off too. The same release made failures clearer: when a session can't publish your design system to Claude, `/design-sync` now says why. If publishing fails on 2.1.334 or later, read the reason the command gives rather than assuming your telemetry setting is the cause.